**`enforcement.fail_closed_on_error`**

`enforcement.fail_closed_on_error` controls what Claude apps gateway spend-limit enforcement does during a Postgres outage. By default enforcement fails open, so inference still flows, unmetered. With `enforcement.fail_closed_on_error: true`, the gateway refuses signed-in developers' inference with the `429` `spend limit unavailable` message until Postgres recovers. The refusal holds even while replicas still pass their readiness check.